A pop-up blocks the click in a school's field-trip booking assistant, yet the code carries on and types the headcount into whatever has focus. The turn held three actions: `navigate`, `left_click` and `type`.

Browser use on the Claude API (`browser_toolset_20260801`) has a set rule for failures when an application handles calls itself. Stop executing at the failed call, but still answer all of them:

1. `navigate` succeeded and gets its normal `tool_result`.
2. `left_click` gets `is_error: true` with a description of the failure.
3. `type` is not run. It gets `is_error: true` and this exact text:

```
Not executed: an earlier action in this turn failed.
```

Every result echoes `"toolset_name": "browser"`, and a missing result gets the next request rejected. The tool runs on Claude Opus 4.8 and later, Sonnet 5 and later, Haiku 5.5, and Fable and Mythos models, outside Managed Agents.